For a company already buying cloud services from Azure, November 18, 2025 marked the arrival of a way to use Claude models with Azure billing. The same route authenticated with OAuth and gave access to the full Messages API. Anthropic released it to Azure customers under the name Claude in Microsoft Foundry.